**Our summarizing call to Claude failed right after we edited an old user message. Isn't compaction exempt from thinking checks, given that it replaces those messages anyway?**

It isn't exempt. On models with preserved thinking, a Claude API compaction request (beta header `compact-2026-09-04`) runs the prefix check, which compares thinking blocks with the conversation that produced them, on the thinking blocks it carries. An edited message can fail that request, and so can a changed `system` or `tools`.

What happens on a mismatch is governed by `thinking.block_binding.prefix_mismatch_behavior`, a setting that needs the `thinking-binding-controls-2026-08-01` beta header. To avoid the mismatch, send the compaction request your history unedited, with the same `system` and `tools` as the requests that produced the thinking.